A team lead at a property-management company is reviewing a maintenance plan for an existing TypeScript server and wants a short list of what the underlying library already supplies, so that her developers do not rebuild it by hand.

According to the Node/TypeScript guide in Anthropic's mcp-builder skill, the official MCP TypeScript SDK provides four things. The `McpServer` class handles server initialization. The `registerTool` method handles tool registration. Integration with Zod schemas gives runtime input validation, meaning a tool's inputs are checked against a schema while the server runs. Tool handlers, the functions that do a tool's work, can be written in a type-safe way. The guide points to the MCP SDK documentation in its references for complete details. It describes v1 of `@modelcontextprotocol/sdk` and is intended only for projects that already depend on v1, with new servers directed to the v2 guide.